**Adding a version to an organization-owned Plugin**

When an organization has updated files for a Plugin that it owns, it adds them as another version of that Plugin through the Claude API. The files of the new version are uploaded in a POST request to the Plugin's `versions` path, with the Plugin identified in place of `{plugin_id}`:

```
POST /v1/organizations/plugins/{plugin_id}/versions
```

This upload belongs to the organization endpoints of the Claude API, where the operation is called Create Plugin Version.